**The shape of a findings summary in tres-report-analyzer**

The TRES Finance plugin for Claude Code, published in the GitHub repository anthropics/claude-plugins-community, includes a skill called tres-report-analyzer. The skill guides Claude through three steps when a user uploads an XLSX export from TRES Finance: identify the report type, run the analysis, and present the findings. Step 3, titled "Present findings", fixes how the written answer begins, proceeds and ends.

Brevity governs the whole response. The skill tells Claude to keep the summary concise, and it gives the reason in one line: "the user wants insights, not a data dump." The opening is a single line that identifies what the report is and the period it covers.

The body follows in order of importance, in four parts: red flags, key metrics, notable items and action items. The first and last parts are conditional, since the skill marks both red flags and action items with "if any". Red flags lead the list and mean failed checks, large discrepancies, missing data and failed syncs. Key metrics come second and are the headline numbers, such as total value, count and gains/losses.

After the findings, Claude is told to close with a brief note about what the user can ask as a follow-up. The skill supplies a sample sentence for this: "I can drill into any specific asset or wallet if you want a closer look".